Whenever a large job comes back unfinished, a seed bank's cataloging tool logs a failure and starts over from the first prompt. The logs show `stop_reason` set to `pause_turn` each time.

The tool calls the Claude Messages API with Agent Skills, the folders of instructions and scripts that Claude runs through the code execution tool. Skills might perform operations that take multiple requests, and `pause_turn` is the signal that the API paused a long-running Skill operation. The paused turn can be continued.

To continue, pass the response back as-is in a later request. In the Python SDK, that means appending `{"role": "assistant", "content": response.content}` to `messages`. The new request must also carry `response.container.id` as `id` in the `container` object, next to `skills`. Without that ID the request runs in a new container, and files from earlier in the turn are lost.